**`max_iterations` and the other ways a tool runner loop ends**

`max_iterations` is an optional limit on the tool runner, the beta Anthropic SDK helper that automates Claude's tool-use loop. If you set it, the runner stops once it reaches that limit. The loop also finishes naturally when Claude returns a message that contains no tool use, whether or not a limit is set. Your own code has a third exit: a `break` statement ends the loop at any iteration.